**`/plugin [subcommand]` in Claude Code**

`/plugin` manages Claude Code plugins. On its own it opens the plugin menu. With a subcommand such as `list`, `install`, `enable`, or `disable`, it performs that action directly:

```
/plugin list
```

After an install, read the install summary. Claude Code can activate a plugin while installing it, and the summary reports whether that happened or whether you need to run `/reload-plugins`.